A graduate student in public policy is writing a thesis on how governments try to keep children safe online. She already works with Claude and would like a research helper devoted to that body of regulation.

The plugin that fits her subject is neimo., which is k-ID's regulatory research assistant for children's digital safety. It is listed in the Claude marketplace at https://claude.com/marketplace/plugins/neimo. It suits her thesis because its field is the regulation she studies: k-ID describes it as answering questions about age thresholds, parental consent, data protection, advertising limits, and enforcement.

To get it, she opens the neimo. page in the Claude marketplace and selects "Add to Claude", which opens in a new tab. The name is written in lowercase and ends with a period, as "neimo."